A running log of new todos and status changes in a Python Claude Agent SDK session comes from two filters and a name check. Todo activity appears as tool calls inside assistant messages, so the loop over `query()` keeps only `AssistantMessage` objects, then only their `ToolUseBlock` blocks. A block named `TaskCreate` marks a new task, and one named `TaskUpdate` marks a change. These blocks appear only when the session has the Task tools, which `CLAUDE_CODE_ENABLE_TODO_TOOLS` turns on for models that lack them by default.

```python
from claude_agent_sdk import query, ClaudeAgentOptions, AssistantMessage, ToolUseBlock

async def log_todos(prompt):
    options = ClaudeAgentOptions(env={"CLAUDE_CODE_ENABLE_TODO_TOOLS": "1"})
    async for message in query(prompt=prompt, options=options):
        if not isinstance(message, AssistantMessage):
            continue
        for block in message.content:
            if not isinstance(block, ToolUseBlock):
                continue
            if block.name == "TaskCreate":
                print(f"+ {block.input.get('subject', '')}")
            elif block.name == "TaskUpdate" and block.input.get("status"):
                print(f"  -> {block.input['status']}")
```